The "Communicating clearly" addition, a system prompt passage asking Claude Fable 5.2 for plain, self-contained final reports, changed the model's writing in Anthropic's testing. On agentic tasks, reports became less dense and used fewer semicolons. On workflow automation tasks, sentences also grew shorter. The passage is meant to be adjusted to your readers and your product, and certain use cases may call for extra instructions about length or about particular details to include.